An integration that needs to react when a Zoom meeting begins, finishes or gains a participant can do so through webhook events. The start of a meeting is reported as `meeting.started` and its end as `meeting.ended`. A participant joining is reported as `meeting.participant_joined`. All three names appear in the table of common events in `setup-zoom-webhooks`, the webhook reference skill of the partner-built Zoom plugin for Claude in anthropics/knowledge-work-plugins.